Free, plus and pro plans are coming to a screenwriting assistant, and its founder wants a different current Claude model behind each plan without shrinking the script length that cheaper users can upload.

Size limits do not vary across the current lineup: all four models have a 1M-token context window and a 128K-token maximum output on the synchronous Messages API. Price and thinking behavior do vary.

| Model | Input / output per million tokens | Thinking |
| :-- | :-- | :-- |
| Claude Fable 5.2 | $8 / $40 | Adaptive, always on |
| Claude Opus 5.6 | $4 / $20 | Adaptive, always on |
| Claude Sonnet 5.6 | $2 / $10 | Adaptive, always on |
| Claude Haiku 5.5 | From $0.10 / $0.50 | Adaptive |

Adaptive thinking means the model decides how much to think, steered by the effort parameter. The Claude Haiku 5.5 figure is a starting price, so the free-plan budget should treat it as a minimum.